**I've registered a customer's bucket for EFS and the test passed. My understanding is that registering is what ties it to our org. Is that the moment?**

Not quite. In Enterprise Frontier Safeguards (EFS) on Claude Platform, a customer's bucket is tied to your Anthropic organization from its first successful attach. This holds for both Amazon S3 and Google Cloud Storage buckets.

Keep that in mind before creating the customer's linked workspace, where you pick the bucket for both storage settings (`safeguards_storage` and `transcripts_storage` in the Admin API). During the beta, talk to your Anthropic account team before attaching a customer's bucket, because the attach can affect whether Transcripts and Safety Cases arrive in your organization's buckets, including your own.